**The declined turn as the cause of repeated refusals**

A declined turn left in a Claude API conversation keeps producing refusals from the same model on later turns. If `claude-sonnet-5-5` refused one message, for example, a history that still holds that message continues to be refused by `claude-sonnet-5-5`. Three fixes apply: delete the turn, rephrase it, or carry on with the model that answered the retry. A message thread calls for a different step, which is to start another thread.